A nonprofit treasurer has a board meeting on Thursday. She has been copying numbers from Claude's chat replies into a spreadsheet, typing the formulas herself, and building slides from scratch.

Claude Cowork can produce those deliverables itself. Available on paid plans (Pro, Max, Ultra, Team and Enterprise), Cowork has Claude execute multi-step tasks and generate polished outputs: Excel spreadsheets with working formulas, PowerPoint presentations and formatted documents. She selects "Cowork" in the message box and describes the budget workbook and board deck she wants. Claude delivers the finished files to her session, where she can preview and download them.

If she wants changes afterward, the spreadsheets and slides that Cowork produces can be edited further with Claude for Excel and PowerPoint.